**Why a Confluence body needs `tojson` on write and `fromjson` on read**

For one Confluence Cloud body format, the document travels as a string of JSON within the surrounding JSON. A write therefore converts the document, held here in the variable `$adf`, to a string first:

```
jq -n '{representation:"atlas_doc_format", value: ($adf | tojson)}'
```

A read reverses this by parsing the string:

```
jq '.body.atlas_doc_format.value | fromjson'
```

Anthropic's confluence-api skill, in the claude-tag-plugins repository, gives these `jq` commands because the field `atlas_doc_format.value` is a nested JSON string.